**HTTP 404 when fetching an RBAC Role by ID**

Status 404 has exactly one endpoint-specific error code attached to it when a Claude Enterprise organization calls Get RBAC Role on the Claude API to retrieve a role-based access control (RBAC) Role. The endpoint's other two specific codes use status 400 instead. For the 404 case, the field `error.details.error_code` in the response body holds `rbac_role_not_found`. Only Claude Enterprise organizations have access to this endpoint, and it can return general HTTP errors too.